An inventory of Claude Tag attachments should keep two values per row, the target ID and the Bundle ID. Every request for an attachment record takes the pair, and the record itself doesn't say which Bundle it belongs to. In the beta Claude Tag API (Claude Enterprise organizations only), that record is a Bundle target, and Python reads it with `retrieve`:

```python
client = anthropic.Anthropic()

target = client.beta.organization.claude_tag.bundles.targets.retrieve(
    "btgt_011CZkZpBv9yQd6wKhAr8MnU1CZkZwPd5fSj8tMxUr3ZcH",
    bundle_id="capp_011CZkZjLP1cWxj5EtMmdgbq",
)
```